The `retry-after` header on a `429` from the Claude Tag API (beta, Claude Enterprise only) gives the number of seconds to wait before resending the request. The `429` itself has two possible causes. Your organization is over one of the Claude Tag API rate limits, or Slack limited the channel lookup that a setup request performs.